**Reading a Managed Agents session's cost so far**

A developer tracking spend on a session in the beta Claude Managed Agents API can read a single amount that covers every turn up to the snapshot. The figure is a running total for the session, not the price of one turn, and it is calculated at public list rates. It arrives as a `BetaMonetaryAmount` in `usage.list_cost` on `session.usage` events, which List Events (`GET /v1/sessions/{session_id}/events`) returns. The field is optional.